**Getting a clue when nothing was logged**

A `prefix_binding_mismatch` entry in `input_transformations` tells you that content before a thinking block changed, and normally you would compare saved requests to see what. Teams that kept no request bodies have another route on the Claude API with preserved thinking models like `claude-opus-5-6`: provoke the 400 error and read it, since it sometimes states the difference, though not always. To provoke it, repeat the request with the `thinking-binding-controls-2026-08-01` beta header and `thinking.block_binding.prefix_mismatch_behavior` set to `"error"`.